**Our company has a few offices, and our accountant works out of yet another city. Which location are we supposed to give as the billing address for Claude?**

Give the primary place of business that receives the product. The billing address on a Claude account is meant to represent that location, so pick the main business site receiving Claude, and not the place where your accountant happens to sit. The choice matters because Anthropic calculates the taxes on your Claude purchases from the billing address. If your plan ties the billing address to your payment method and the card is registered somewhere else, you can ask Anthropic's Support team for a different address by sending documentation that verifies your primary business location.